If all endpoints of the beta Claude Tag API respond with `404`, there are two possible reasons. Either the organization doesn't have the API enabled, which is worth checking because access is limited to Claude Enterprise organizations, or the request left out the beta. The fix for the second reason is to add an `anthropic-beta` header whose value is `experimental-claude-tag-2026-10-21`, which every call to this API needs.